Sam changed a value in a Claude Code settings file for his robotics project, and Claude Code behaves as though he hadn't. His instinct is to paste the value into more files.

The better first step is `/status`, which shows the files Claude Code loaded. An ignored value then has one of three causes:

* **Something else sets the same key.** It can be a higher-level file, `--settings`, a managed source, a flag, or an environment variable. A few security keys also keep their strict value from any file.
* **The file can't set that value.** For example, `permissions.defaultMode` set to `auto` has no effect from project or local settings.
* **The file is broken.** Invalid JSON or a rejected value can stop it from loading.

Running `claude doctor` lists the settings entries that Claude Code rejected.